Fixing a bug on Carvana's retail science team can be one more message in a Slack thread, because engineers request the pull request directly from the analysis posted there. Alerts reach them already investigated, with the owner of the broken code identified and tagged. The root-cause write-ups follow a fixed format that was learned from one prompt and has been followed ever since, according to Anthropic's case study. This flow runs on a standing prompt given to Claude Tag.